**Learning interactively what Claude can do**

A developer who wants to explore Claude's capabilities hands-on has two interactive options in a reference answer from Anthropic's Claude Cookbook RAG (retrieval augmented generation) guide, dated July 2, 2024. Someone who prefers working in Jupyter notebooks can use the Claude Cookbooks. Someone who wants a tool that generates prompts can find one, the prompt generator, in the Developer Console. The recorded Claude 3.5 Sonnet judge accepted an answer that named both.